**Q: For repeat parts I'm guessing Claude for Manufacturing skips the CAD model but still makes me confirm something before pricing. True? And why look up history before modelling?**

True. In the `rfq-to-quote` skill, step 7, the design step, can be skipped, but Gate 3, where the estimator confirms the design, never is. Even a repeat part stops there, on its routing and tolerances.

The order is deliberate. Step 6 pulls cost history and routings before step 7 because a current-revision routing makes the design a cross-check rather than the basis of the price. A line with such a routing skips step 7 unless the estimator asks for a cross-check.